`client.files.download(file_id)` and `client.files.retrieve_metadata(file_id)` both take a file ID in the Anthropic Python SDK, but they return different things. `download` sends GET `/v1/files/{file_id}/content` and returns the file's content as a `BinaryAPIResponse`. `retrieve_metadata` sends GET `/v1/files/{file_id}` and returns `FileMetadata`.

```python
content = client.files.download(file_id)        # BinaryAPIResponse
meta = client.files.retrieve_metadata(file_id)  # FileMetadata
```